The engine behind the Contract Reasoning skill is a local MCP server bundled with Anthropic's Claude for Healthcare plugin at `servers/documents/src/index.mjs`. It runs on the user's own machine, owns both the database and document extraction, and exposes typed tools through which every read and write passes. The server makes no network calls of its own. One caveat applies: liteparse, the extractor that provides OCR (optical character recognition) for scanned pages, downloads a tesseract language file the first time its OCR is used.